Message Threads in the Claude API revolve around a `thread` field, which has rules of its own. `cache_control` can be used on a thread. Not every feature works with threads, because some are unsupported, so a project should check its feature list first. Other aspects of Message Threads include replay, what ends a thread, how long a thread lasts, and the effect on price and rate limits.